The `url` argument of `url_policy(context, url)`, the check that the Anthropic Python SDK's browser toolset (`browser_toolset_20260801`) runs on `navigate` calls, holds the string exactly as the model wrote it. The SDK does not trim it, does not normalize it and adds no scheme. If the model asks for `example.com`, the policy receives `example.com` without `https://` in front, and a leading space stays in place. Any cleanup or interpretation needed to judge the address is the job of the policy you write.